Priya joined a mobile team last week and keeps a sticky note on her monitor listing the Claude Code commands she has picked up from coworkers. When she forgets one, she scrolls through old chat messages to find it.

She can throw the note away. Claude Code has a built-in command menu: typing `/` in a session shows the commands available to her, and the list narrows as she types letters after the slash. A few letters of a name she half remembers are enough to cut the list down.

Commands control Claude Code from inside a session, for tasks such as switching models, managing permissions or clearing context. One condition matters for Priya: a command is only recognized at the start of a message, so the `/` has to come first.